A routing layer that spreads requests over several Claude models should attach the `web_search` tool only where it will be accepted. It can find out ahead of time, with no trial request carrying the tool, by asking the Models API about each model. The value to read on the model is `capabilities.server_tools.web_search.supported`.